Lena's `~/.bashrc` prints a log line and starts a helper process. She notices that line appearing while Claude is still composing its first shell command, before she has been asked to approve anything, and she would rather nothing in her profile run that early.

This is Claude Code's shell head start. It can run the user's shell startup files while Claude writes the first Bash command of the session, ahead of that command's permission prompt. To switch it off, she sets `CLAUDE_CODE_DISABLE_SHELL_HEAD_START` to `1`:

```bash
export CLAUDE_CODE_DISABLE_SHELL_HEAD_START=1
claude
```

Her colleague on Windows can use the same variable, and there it also turns off PowerShell's early start:

```powershell
$env:CLAUDE_CODE_DISABLE_SHELL_HEAD_START = "1"
claude
```

Either way, Claude Code v2.1.327 or later is required.